The page titled "Migration guides" in the Claude Platform documentation is a collection point. It gathers, in one list, the guides for migrating to the latest Claude models from previous Claude versions. Each entry is named after the model that a developer is moving to: Claude Fable 5.2 and Claude Mythos 5.2, Claude Opus 5.6, Claude Sonnet 5.6, or Claude Haiku 5.5. A developer upgrading an application opens this page and picks the guide for the target model.